Trying out a memory cleanup in Claude Managed Agents puts the agent's existing memories at no risk of being rewritten. If the reorganized version turns out poorly, the developer inspects it, throws it away, and still has the original store exactly as it was. This holds because a dream (the asynchronous curation job, in research preview on the Claude API) leaves its input memory store untouched and writes everything to a second store, the output memory store.